**`createSdkMcpServer` and session startup time**

`createSdkMcpServer` creates in-process MCP servers for the Claude Agent SDK for TypeScript. Version 0.3.281 improved the startup time of `query()` sessions that use these servers by running their handshake inside the SDK. One consequence came with the change: `initialize` may wait up to 250 ms for the in-process servers.